**What the consolidated dataset is for in claude-for-manufacturing**

The claude-for-manufacturing plugin, in the GitHub repository anthropics/claude-plugins-official, has a skill called `data-consolidate` that emits one queryable working file, the consolidated dataset. Its v1 format is an Excel workbook with one tab per entity. Version 6 of the dataset's contract says that every data-dependent skill reads this file rather than the raw sources, and that three skills also read a raw export: `root-cause-capa`, `ncr-writeup` and `daily-production-report`. Both arrangements are deliberate.

The dataset's authority covers the join. Nowhere else are the plant's sources matched on the six keys, normalized through the documented ladder, and their failures sorted into the eight mismatch classes. Any question about which records go together belongs here: which parts came off which work order, where a suspect quantity physically sits, what a lot traces to. Answering such a question from a raw export rebuilds the join by hand, which is the manual work `data-consolidate` exists to end.

Two kinds of data fall outside that authority. The first is a high-frequency sensor trace. The workbook has no sensor tab, and the contract says it should not have one: a spindle-load curve at sub-second resolution is not an entity keyed on an anchor (part, production work order, sales order, lot or asset), and folding it in would produce a workbook nobody can open. `root-cause-capa` reads the historian export for these traces.

The second is a value as recorded rather than as normalized. The ladder rewrites keys, and a joined view may have moved a row into a mismatch class, whereas a computed control chart needs the measurement the way the gage wrote it. For that, `root-cause-capa` and `ncr-writeup` read the quality export.